**Briefing: role-based access to Claude Code cloud sessions and Remote Control**

*What changed.* Anthropic's changelog on claude.com carried an entry titled "Enterprise custom roles now cover cloud sessions and Remote Control." Its one-line summary reads: "Owners can control access to Claude Code cloud sessions and Remote Control by role." The entry is filed under the IT and admins department and the Enterprise account type.

*What it means.* A custom role on a Claude Enterprise account carries a set of permissions, and two Claude Code features, cloud sessions and Remote Control, are now among them. Because access follows the role, an organization no longer has to open these features to everyone in a single step. It can grant them to the teams that are ready and leave other teams for later.

*Where the controls are.* Both permissions are set inside the custom role itself. An Owner goes to admin settings and edits the role in question, and the two permissions show up on that role's Capabilities tab. The changelog entry illustrates this with a Capabilities tab on which Claude Code cloud sessions and Remote Control are both switched on.

*Who it applies to.* The announcement concerns Enterprise accounts, and it names Owners as the people who control this access by role.